A client-side fallback retry reuses the settings of the original request. In this beta Claude Platform SDK middleware, a refused request is resent to a listed fallback model, and that model may reject one of the inherited settings with a 400 error. The error names the field. On the fallback entry (that model's item in the list), assign the field a different value, or assign `null` to remove it. The error `thread_fingerprint_mismatch` has its own fix, described under Message threads in the client-side fallback reference.